**Passing `redacted_thinking` blocks back to the Claude API**

`redacted_thinking` blocks carry Claude's reasoning in encrypted form after safety systems flag it during extended thinking. The encryption does not discard that reasoning. When an application passes the blocks back to the Claude API, they are decrypted, and Claude can continue its response without losing context. The decryption takes place once the blocks return to the API, so the copy that the application holds stays encrypted.